One Anthropic MCP tunnel deployment can front several private MCP servers, each under its own subdomain. The pairing of subdomain to upstream URL is written as plain YAML key-value entries, for example `echo: http://hello-mcp:9000`, with one entry per server. Writing it as a YAML list of objects is wrong, and the proxy then exits with `cannot unmarshal !!seq into map[string]string`. This flat map is the `routes` block of `mcp-proxy.yaml`, the config file that Anthropic's mcp-proxy reads.